Two questions about Claude Opus 5 lead to two different documents. When the question concerns safety evaluations or the decisions about deploying the model, the answer is on anthropic.com in the system card. When it concerns the prompt the model runs with on claude.ai and in the Claude apps, the place to look is the release notes on platform.claude.com, which publish the system prompt. Checking which subject is wanted avoids opening the card when the prompt was meant, or the reverse.